# Questions about tools and permissions in Claude Desktop on 3P Code sessions

These answers are for administrators of Code, the Claude Code interface embedded in Claude Desktop on third-party (3P). The keys go in the configuration that devices receive.

**How do I take a tool away from Code sessions?**
Use `disabledBuiltinTools`, which removes tools.

**What if the tool should stay but need approval?**
Use `builtinToolPolicy`, which requires approval. The two keys answer different needs: the first removes a tool, and the second puts approval in front of it.

**Can I remove bypass permissions mode?**
Yes. `disableBypassPermissionsMode` removes that mode. The other permission mode setting available to you is Auto mode, which you can configure.

**Does the sandbox contain hooks?**
No. The sandbox is the mechanism that carries your folder and network limits to shell commands, and three kinds of extension run outside it: hooks, local MCP servers, and mods. Limit which of them are allowed to run.

**Which control matches which goal?**

| Goal | Control |
|---|---|
| Remove a tool | `disabledBuiltinTools` |
| Require approval for a tool | `builtinToolPolicy` |
| Remove bypass permissions mode | `disableBypassPermissionsMode` |
| Restrict hooks, local MCP servers, and mods | Limit which of them run |

**Must I set all of them?**
No. Choose the limits that your deployment needs.